A farm-management tool summarizes field reports with Claude, and its Python job scheduler paces work using throughput numbers typed into a config file months ago. The maintainer would rather read the real figures, including those handed down from the organization.

The Python SDK exposes the Rate Limits API's workspace listing for this. Passing `include_inherited=True` adds inherited values to the workspace's own overrides:

```python
client = anthropic.Anthropic()

rate_limits = client.organization.workspaces.rate_limits.list(
    "wrkspc_01JwQvzr7rXLA5AGx3HKfFUJ",
    include_inherited=True,
)

for entry in rate_limits:
    for limit in entry.limits:
        print(f"{limit.type}: {limit.value} ({limit.source.type})")
```

The loop needs no paging logic, because iteration fetches further pages automatically. For every limit, `limit.type` names the limiter, `limit.value` gives the number, and `limit.source.type` says `workspace` or `organization`. The default client takes the Admin API key from `ANTHROPIC_API_KEY`; workspace-scoped keys aren't accepted.